**How do I spot which of our Claude API calls could move to batch processing?**

Ask one question at each call site: is a user waiting on this response? Work that nobody is waiting on is a candidate for batch. A cost profile calls this latency tolerance, and it sorts an application's traffic into responses that a person needs right away and work that can batch.

An autocomplete feature has someone watching the screen, for example, while a weekly job that summarizes old tickets has no one waiting. Batch processing counts as a free win, meaning that it lowers what you pay without lowering output quality, but it adds latency, which is why the question of who waits comes first.